Noor has one week to prepare a Claude Enterprise launch for an architecture practice, and she wants to know where a quick choice could hurt later. Four Claude Enterprise settings are hard to undo and call for extra care:

- **Domain claiming** brings personal accounts on the company's email domain into the organization and can't be reversed once on.
- **Organization topology**, or how many organizations the company runs: a later merge or split means re-provisioning every affected member.
- **Group structure**: most controls attach to groups, and changing a live IdP-group-to-role mapping (IdP means identity provider) shifts access for every member it covers.
- **Data retention**: the period is adjustable, but conversations already deleted under a shorter window are gone for good.

Noor should give these four her closest review before launch.